**Worked example: stopping a Message Batch submitted with the wrong prompt (Go)**

Suppose a nightly job sent a set of product descriptions to the Message Batches API, the Claude API service that processes Messages API requests asynchronously at 50% of standard prices. Shortly afterward you notice that the prompt template was outdated. You want to confirm that the batch is there and then stop it, using the Claude Go SDK.

Step one is to print the IDs of your batches. `client.Messages.Batches.ListAutoPaging` returns an auto-paging iterator, so a single loop is enough. The `Limit` field of `MessageBatchListParams` takes a value wrapped in the `anthropic.Int(...)` helper.

```go
iter := client.Messages.Batches.ListAutoPaging(ctx, anthropic.MessageBatchListParams{Limit: anthropic.Int(20)})
for iter.Next() {
    fmt.Println(iter.Current().ID)
}
if err := iter.Err(); err != nil {
    log.Fatal(err)
}
```

`iter.Next()` advances, `iter.Current()` hands back the batch at that position, and `iter.Err()`, checked once the loop is over, tells you whether the listing ran into an error.

Step two is the cancellation. Here `batch` is the value that `client.Messages.Batches.New` returned when the job created the batch.

```go
canceled, err := client.Messages.Batches.Cancel(ctx, batch.ID, anthropic.MessageBatchCancelParams{})
if err != nil {
    log.Fatal(err)
}
fmt.Println(canceled.ProcessingStatus) // "canceling"
```

The third argument has no fields filled in, but it can't be dropped: `Cancel` expects a `MessageBatchCancelParams` struct after the batch ID even when it is empty. The call gives back two values, the batch and an error. On the returned batch, `ProcessingStatus` reads `"canceling"`, so code that compares it with `"canceled"` will not match.